An MCP tunnel on Claude Platform (research preview) delivers each request in four hops:

1. The Anthropic back end sends it to the tunnel edge, on the Cloudflare network, over outer mTLS.
2. The edge carries it to cloudflared over the connection that cloudflared already holds open.
3. cloudflared passes it to the proxy on `localhost:8080`.
4. The proxy routes it by hostname to the upstream MCP server in your private network.

The response retraces these hops in reverse.